# How to inspect a running MCP App in Claude Desktop and on iOS

An MCP App is an interface that appears in a Claude conversation together with a tool call to an MCP (Model Context Protocol) server. When one fails to render or load, the tool call is usually still visible in the chat, and you can examine the app with browser developer tools. Claude Desktop and the Claude iOS app both support this.

## In Claude Desktop

1. Open **Help > Troubleshooting** and click **Enable Developer Mode**. The menu bar gains a **Developer** menu.
2. Press `Cmd+Option+I` on Mac or `Ctrl+Shift+I` on Windows to bring up Developer Tools.
3. Inspect the tool call element. You are looking for two iframes, one nested inside the other. Your app is the content of the inner one.

The **Developer** menu also shortens the edit-and-test cycle. After you change `claude_desktop_config.json`, choose **Reload MCP Configuration** there, and the changes take effect without a restart of Claude Desktop.

## In the Claude iOS app

On iOS the app runs inside a `WKWebView`, and you inspect it from a connected Mac.

1. Set up the device and the Mac for Safari's Web Inspector by following Apple's guide at https://developer.apple.com/documentation/safari-developer-tools/inspecting-ios.
2. With the device connected, open Safari's **Develop** menu on the Mac. The Claude web view is listed under your device.
3. Use the console, the network panel and the element inspector the same way you would on desktop.